**Clearing a Claude Tag Bundle's description or instructions**

Removing the `description` or `instructions` of a Claude Tag Bundle takes an explicit value: either null or an empty string. A request that clears the description and touches nothing else looks like this:

```
POST /v1/organizations/claude_tag/bundles/{bundle_id}

{"description": null}
```

Here the Bundle's name and instructions stay as they were, because a field left out of the request is unchanged. The endpoint is Update Bundle in Anthropic's beta Organization API, a partial update that covers a Bundle's name, description, and instructions.